The founder of a small payroll startup asks Claude for a prospect's job title, then later asks whether that prospect's company fits what he sells. He wonders why only the second request involves facts about his own business.

The Common Room plugin's contact-research skill calls those facts "company context": what the user's company sells and who it sells to, its ICP. The skill tells Claude to load that context only when a step uses it, for fit, ICP or positioning, and not for plain lookups such as a title. When it is needed, `Me.company` supplies the company's name, domains and a summary. If `Me.company` is empty, Claude is to look the company up as an Organization, then search the web. Only when neither helps does the skill have Claude ask the founder, and it asks once per session.